Two applications for a plumbing job sit side by side. One is a clean, well-designed page. The other is four uneven lines typed on a phone. The shop owner suspects the tidy one should rank higher and asks whether ignoring polish will give her a weaker list.

The fair-screening reference in the hiring-screener skill, part of Anthropic's small-business plugin, argues the opposite. It says scoring only against the rubric (the skills, experience and requirements in the job post) produces a better shortlist. Its claim is that "the strongest field hire in a trade often has the worst resume in the stack," and that each point of score spent on presentation is one not spent on whether the person can do the job.

So the skill has Claude compare both plumbers on the stated requirements, and the four-line application competes on the work it describes.